**Our staff already use Claude chat daily. Am I right that Anthropic's nonprofit webinar on going past chat covers Projects, Skills and Connectors?**

That's right. The session is "Claude for Nonprofits: Moving Your Workflow Beyond Chat," an Anthropic webinar that is available on demand. Anthropic bills it as a hands-on session about what comes after chat, and it names three things as that next step: Projects, Skills and Connectors. The webinar shows all three on real nonprofit workflows. On Anthropic's nonprofit resources page, it carries the tags Claude for Nonprofits and Claude apps.